**How `MCPServer` generates tool definitions**

The `MCPServer` class in the Python SDK for the Model Context Protocol (MCP), version 2.4.0 or higher, generates tool definitions automatically. It draws on two things already present in Python code: type hints and docstrings. Tools are functions that the LLM can call with user approval, and deriving their definitions from the code makes them easy to create and maintain.

```python
from mcp.server import MCPServer

mcp = MCPServer("weather", version="1.0.0", subscriptions=False)
```